Yesterday a food-truck locator's GitHub Actions job was moved into a `production` deployment environment. Today its Claude API login is refused with a `401` that says only `Authentication failed`.

The job uses Workload Identity Federation (WIF), in which a federation rule checks the claims in GitHub's identity token before an Anthropic access token is issued. The place to look is the authentication history page in the Claude Console, `https://platform.claude.com/keys/workload-identity?tab=history`. In most cases, the entry for the attempt gives the deny reason.

A reason of `match_subject_prefix` points to the most common cause on the GitHub Actions side: the `sub` claim's format doesn't match the rule. Its trailing segment changes among `ref:...`, `environment:...` and `pull_request` events. A rule written for `repo:your-org/your-repo:ref:refs/heads/main` won't fit an environment-gated run, whose `sub` is `repo:your-org/your-repo:environment:production`. Setting `subject_prefix` to that value fits a deploy job, with required reviewers gating the environment in GitHub.